**Q: Both my MCP client and my server support the old handshake as well as the new per-request style. I assumed they'd settle on the old one to be safe. Is that what happens?**

No, the client stays modern when a mutually supported modern version exists. In Model Context Protocol revision `2026-07-28`, each side here is dual-era: it supports modern versions (per-request `_meta`, `2026-07-28` and later) and legacy versions (`initialize`, `2025-11-25` and earlier). The pairing works. On stdio, the client's `server/discover` probe returns a `DiscoverResult` or an `UnsupportedProtocolVersionError`. On HTTP, the first modern request succeeds or comes back with a modern error. Those are the same signals that a modern-only server would give.